**Data-dump tools and their cheaper replacement (Claude API)**

A data-dump tool returns a broad body of records regardless of the question, and all of it lands in Claude's context as input tokens. The cheaper design for a Claude API application is a narrow accessor that fetches one relevant item:

```
get_all_policies()      # broad: avoid
get_policy(claim_id)    # narrow: prefer
```

Some tools have to return lists. Those should accept `limit`, `fields` and `date_range` parameters so that a call can restrict how much comes back.